**The disallowed tools option (Claude Agent SDK)**

`disallowedTools` (TypeScript) or `disallowed_tools` (Python) is the Claude Agent SDK option that acts on both layers of tool access: availability, meaning presence in Claude's context, and permission, meaning approval of a call. The form of the entry decides which one applies. A bare built-in name such as `"Bash"` removes the tool from context. A scoped rule such as `"Bash(rm *)"` leaves the tool in context and denies the calls that match the rule as written.

```typescript
options: {
  disallowedTools: ["Bash(rm *)"]
}
```